A 503 error while you check a newly attached bucket on Claude Platform may call for only a short pause. This can happen during testing of customer-owned storage for Enterprise Frontier Safeguards (EFS, beta), where you send Messages API requests that hold no sensitive data and use that workspace's own credential. Look at the error's code: if it is `storage_not_ready`, retry in a minute.